While reconciling the month's spending, a bookkeeper at an API customer opens the Cost page in the Claude Console. Beside the entries she recognizes there is one labeled **No API key**, and she can't match it to any key the company issued. She wonders whether it is an error.

The entry is legitimate. On the Claude Console's Cost page and Usage page, **No API key** includes Claude Code usage from developers who signed in without an API key. Several of her company's developers sign in that way, so their Claude Code activity is part of that line.

To learn who is behind the amount, she can set **Group by** to **User** on either page. That grouping needs a role able to see every member and workspace, such as Admin.